A legal-research tool uses Claude to generate a summary index of documents, and its eval scores answers drawn from that index. The developer is tuning the prompt that generates the index. To check for drift, he re-scores the index already on disk, finds the number stable, and credits the new prompt with the whole gain.

That check misses a source of noise. In eval hill-climbing for Claude-powered apps, a no-change control is a run without the round's change, scored beside the candidate. Here a stochastic build, one whose output varies from run to run, sits between the lever being changed (the prompt) and the score. In that situation the control must re-run the build as well as the scorer. He regenerates the index with the unchanged prompt, scores that fresh index, and compares the candidate with it.